A user who violates the Code of Conduct in the Model Context Protocol (MCP) community can be warned, muted or temporarily banned. That authority belongs to people who have moderation rights on Discord and GitHub Discussions, who can use moderation tools and private moderation channels, and whose names appear in the community moderator roster. They are the project's Community Moderators, and SEP-2148 (MCP Contributor Ladder, 2026-01-15) grants them these privileges. The SEP is Final, so it records the design as accepted.